**What traffic must leave the network for a tunnel to work**

DNS and outbound TCP 443 to the required hostnames have to pass the firewall. If the network has a forward proxy, its setup comes before the install; that step can be skipped when it was already done for this install, or when following "Add a host", which copies the first host's files. An organization with an IP allowlist has an Owner add the deployment's egress address, or the forward proxy's. These are the network prerequisites for a Claude Enterprise MCP tunnel.